**When the email agent decides to offer an action**

Suppose a user writes, "I need to follow up on the ACME Corp invoice payment." In the email-agent demo of the `claude-agent-sdk-demos` repository, the agent searches emails and learns that Invoice #2024-001 is 15 days overdue. Having spotted a concrete need, it creates an action instance, meaning a one-click operation with its parameters already supplied. The demo's Actions Specification (v2) describes the mechanism conceptually: the agent includes a specially formatted object in its chat reply, with a `type` of `"actions"` and an `actions` array, written as `{ type: "actions", actions: [...] }`.